**Q: I've been wrapping every stub's return in `{ value }`. Do the turn and prompt events in a Claude Code mod test work the same way?**

A: They don't. Under `claude plugin test`, a stub (a hook that answers in Claude Code's place) for one of these events returns the event's own result, with no `value` wrapper:

```typescript
on('turn.start', ($, e) => ({ turnId: e.turnId }))
on('prompt.submit', ($, e) => ({ text: e.text }))
on('prompt.fill', () => ({ isFilled: true }))
on('turn.complete', () => ({ text: '' }))
```

To run your mod's `turn.complete` hook, fire the event from the test's `$` after registering the stubs, with your own text in place of each `'...'`:

```typescript
await $.turn.complete({ turnId: '...', reason: 'answer', answer: '...', durationMs: 0, isAborted: false })
```